**Q: I call the beta plugins API from Java, and after moving to 3.22.0 my imports for the plugin error types broke. What was reorganized?**

Three type changes hit beta plugin callers in Anthropic Java SDK 3.22.0 (2026-12-14), the release that added plugins outside beta.

First, the error and details types for `plugin_name_taken`, `registration_pending`, `scan_failed`, `scan_pending`, `skill_name_taken` and `unsupported_charset` lost their Beta prefix and moved out of the beta namespace, which explains the broken imports. Second, plugin types that had been nested under each use became shared named types. Third, an installation setting's target lost its `organization_member` variant, so remove any code that handles or builds that case.